After moving a framework-migration agent from the Messages API to Managed Agents, a developer hunts for the switch that keeps long histories from overflowing. The team's dashboard should also show each moment the history was condensed.

There is no switch to find. In Managed Agents, compaction (beta), which replaces older content with a summary, is always on. It compacts the session's conversation history so that it fits the context window. That differs from the Messages API, where the agent had to opt in with a `compact_20260112` edit and compaction began at 150,000 input tokens by default.

For the dashboard, each compaction emits an `agent.thread_context_compacted` event, so counting those events gives the number of compactions in a session. Managed Agents compaction is available on the Claude API, Claude Platform on AWS and Claude Models on Google Cloud (Anthropic managed), with models such as Claude Opus 5.6.